**"Rejected Claude Code's elicitation capability" error**

This Claude Code error means that a Model Context Protocol (MCP) server built on Java MCP SDK 0.11.0 through 0.17.0 refused the connection. Claude Code declares the `form` and `url` elicitation modes in its handshake, and those SDK versions can't parse them.

```text
This server (Java MCP SDK 0.17.0 or older) rejected Claude Code's elicitation capability. Set "bareElicitationCapability": true for it, or upgrade to Java MCP SDK 0.17.1+ (Spring AI 1.0.7+ or 1.1.6+).
```

A server can fail with its own text instead, such as one containing `Unrecognized field "form"`. The fixes are the same.